Tanner Jones, CEO of Vulcan Technologies, summed up his company's early record in Anthropic's November 2025 article on YC startups: "In four months, with three founders, only one of whom was properly technical, we secured state and federal government contracts and raised an $11m seed round from some of the top VCs. None of this would have been possible without Anthropic's unbelievable tools." He named Claude Code as a major component of that success.